The agent's `bash` tool runs inside the container of the MongoDB cookbook's self-hosted sandbox for Claude Managed Agents, so the agent can read the `MONGO_URI` connection string. The sandbox's README calls this fine when the task is trusted. For least privilege, it recommends swapping the built-in toolset for a custom worker tool that exposes a narrow `mongo_query(...)` instead of the raw URI. Users who prefer the MongoDB shell can add `mongosh` to the image from MongoDB's apt repo and call:

```sh
mongosh "$MONGO_URI" --eval '…'
```